A tutoring conversation on the Claude API that runs for many turns can have its early exchanges condensed into a model-written summary, produced server-side. Two consequences follow. The summary must be generated, so the chief latency decision is which turn, if any, is left waiting for it. The model also sees the summary in place of the original turns, so an eval should confirm that it still recalls what the student said earlier. The feature that does this is compaction.